**Q: We don't enable beta features. How do we get a per-turn reminder into a Claude API tool loop without them?**

Without the `mid-conversation-system-clear-at-2026-08-21` beta, put the reminder in the same user message that returns the tool output, as a `text` block placed after the `tool_result` blocks:

```json
{"role": "user", "content": [
  ...tool_result blocks,
  {"type": "text", "text": "Reminder: cite the file path for each finding."}
]}
```

Repeat this on each iteration and keep every earlier copy where it was sent. Removing one edits the history, and the prompt cache misses from there.

Check the model before adopting this. Claude Sonnet 5.5 can ignore reminders that arrive after every tool result, and that applies both to this `text` block and to the beta's `role: "system"` message with `clear_at: "next_user_message"`. On that model, send neither form on every iteration.